Connectors, which let Claude access apps and services, were added by Anthropic to some existing Team organizations in November 2026. The change applied to some of those organizations, not to all of them. To see which connectors a given organization has, or to remove one, navigate to Organization settings > Connectors. An enabled connector is available to the team but doesn't automatically grant anyone access to the service.